Sunita maintains an internal wiki and is happy for Claude Tag sessions to read it, but she doesn't want the allow rule to cover requests that change or remove pages. She notices that `methods` is null on the rule and had assumed this was a cautious setting.

It is the broadest one. On a Bundle Domain, which is a Bundle's network rule, a null `match.methods` covers every HTTP method, `POST` and `DELETE` included. To narrow it, she calls the Claude API's beta Update Bundle Domain endpoint with an explicit list. The accepted values are `"GET"`, `"HEAD"`, `"POST"`, `"PUT"`, `"PATCH"`, `"DELETE"`, and `"OPTIONS"`.

```json
{"match": {"methods": ["GET", "HEAD", "OPTIONS"]}}
```

The array is taken as the whole list of methods. Since Sunita leaves `action`, `hosts`, `path_patterns` and `ports` out of the body, those remain as they were.